**Decision guide: what happens when a plugin calls `$.telemetry` in Claude Code**

`$.telemetry` is a noun, one of the named parts of the `$` interface that a Claude Code plugin's hooks receive. The built-in `telemetry` mod gives its `log` and `mark` calls their behaviour. Four questions predict what a call will do.

*Is the mod present?* The CLI seats it on every build whose own analytics are on, and on no other. Where it is absent, a plugin finds no `$.telemetry` noun at all, or, on an engine that has the noun of its own, finds one whose calls queue nothing. Both cases mean "no analytics here".

*Can it be added by hand?* It is not meant to be installed or loaded with `--plugin-dir`. Its folder contains a manifest so that it reads like every other plugin, not so that it can stand alone.

*Where is the entry going?* An entry names its destination with `to`. A `telemetry.log` for `collector`, the telemetry collector an operator configured, passes the mod's gate on `telemetry.*` from any caller, so the next question does not apply to it.

*Who is calling?* For anything else, the gate lets through the engine, callers in the built-in tier, and an official plugin's row or mark. Any other caller is refused, and the call is also refused when the gate itself throws. In practice, the mod serves the plugins bundled with the CLI and the official ones, and no one else's rows or marks.